**Q: Non-US subsidiaries: how does the entity-compliance skill set them up?**

Always through the custom jurisdiction definition flow. The entity-compliance skill in Anthropic's claude-for-legal corporate-legal plugin gives its reason directly: "International filings vary enormously by jurisdiction." In that flow, Claude asks about the filing type, when it is due, the typical fee and the local agent, and saves the answers in the `custom_jurisdictions` block of the tracker file, `compliance-tracker.yaml`.

There is an ordering condition as well. The skill tells Claude that the filing type, cadence and fee should be confirmed with the local filing agent or registered office agent before the tracker is populated. For an international entity, that confirmation comes first and the tracker entry comes after it.